**Mocking the plugin create response for unit tests. What should the fixture look like?**

Model it on the Claude Enterprise Plugins API's example reply to `POST /v1/organizations/plugins`. There the object's `type` is `plugin`, and `served_version_id` equals `latest_version_id`, both holding one `pluginver_` ID. `served_version_pinned` is `false`, the owner is the organization, and the creator is an `api_actor` identified by `api_key_id`. An excerpt:

```json
{
  "type": "plugin",
  "served_version_id": "pluginver_01Km7tL4pR9xF5sU2zV3jP6q",
  "served_version_pinned": false,
  "latest_version_id": "pluginver_01Km7tL4pR9xF5sU2zV3jP6q",
  "owner": { "type": "organization" },
  "created_by": { "type": "api_actor", "api_key_id": "apikey_01Nq9vN6rT2zH7uW4bX5mR8s" }
}
```

A complete fixture also needs `components`, `reach`, `marketplace_id`, `organization_installation_preference` and `organization_installation_preference_inherited`. The example sets the last two to `"available"` and `true`, and `reach` to `"remote"`.